**Q: Our Claude API research agent investigates several unrelated questions in sequence. If I parallelize them, it's the same work at the same price, just faster, right?**

It can be faster, but don't assume the price holds. Running independent subtasks as subagents side by side is the right lever for this shape, and each subagent can have its own model and effort setting.

Cost can rise for two reasons. Each subagent reads its own context, and requests sent together don't share a prompt cache, so you can't count on one simultaneous request warming the cache for its siblings. Compare cost per task along with seconds and quality when you test the parallel version against the sequential one.